**Q: I came across a file called `connection.md` under an `rtms` folder in Anthropic's knowledge-work-plugins repo. What is it, and what does it belong to?**

That file is the RTMS connection reference, found at `partner-built/zoom-plugin/skills/rtms/references/connection.md`. It is part of the partner-built Zoom Plugin in Anthropic's knowledge-work-plugins repository on GitHub. The Zoom Plugin is a Claude plugin for planning, building and debugging Zoom integrations.

The reference documents the WebSocket connection protocol for Zoom RTMS, the interface over which an app receives audio, video, screen share, transcript and chat data. It covers the connection flow from the start webhook to media delivery, signature generation, the numbered message types, and pitfalls such as duplicate connections, heartbeats and reconnection.